**Joining a Zoom Video SDK Session on macOS: The Overall Pattern**

The Zoom plugin is a Claude plugin for planning, building and debugging Zoom integrations. It lives at partner-built/zoom-plugin in the GitHub repository anthropics/knowledge-work-plugins. Among its skills is one named video-sdk, which covers the Zoom Video SDK, and that skill contains a short example titled macOS Session Join Pattern. The example is a single Swift function with this signature:

```swift
func joinSession(sessionName: String, userName: String) async throws
```

The function takes two strings, the name of the session and the name of the user. It is declared both `async` and `throws`.

Its body moves through a fixed sequence. A video token is fetched first. The SDK is then initialized, its delegate is assigned, and the session is joined. Video and audio are started at the very end.

That final stage does not call a method directly on the SDK object. It goes through two helper properties, one for each kind of media, and video comes before audio:

```swift
try videoSDK.videoHelper.startVideo()
try videoSDK.audioHelper.startAudio()
```

Both lines come after the join call, and both are marked with `try`.

Two notes accompany the code. The first says that starting and stopping media should stay tied to session callbacks. The second concerns the desktop environment: an app should handle device switching and permission denials cleanly. The function shows the order of the calls, while the notes state this guidance in prose and give no code for callbacks, device switching or denied permissions.